A city transit agency has no shareholders or valuation, so the developer behind its staff scheduling system is unsure how to answer Anthropic's company questions. The agency uses Claude in a vendor's product and is applying from the vendor's link for zero data retention or Enterprise Frontier Safeguards (in beta). The Verification Portal, Anthropic's site for applying to programs, takes different details from public bodies such as government agencies. A public body supplies a government web page that names it, and can skip the finance figure, the majority owner, and the registration details. There is an exception to check first. A separate legal entity, or a government-owned or controlled lab, enterprise, or fund, still gives its registration details, so an agency set up that way must collect them.